**Code Review for Claude Code: when it turns on immediately**

Code Review for Claude Code sometimes turns on right away during setup, with no other window opening after an owner clicks "Turn on" in Organization settings > Claude Ship. This means that the organization has already linked the Claude GitHub App or added repositories. To add repositories from there, click "Add" above the repositories table. The feature requires a Team or Enterprise plan without zero data retention.